Noor, a technical writer, has run one browser session for days and needs a report Claude produced near the start, which she cannot see among recent results. She also has to point a recurring job at the right GitHub repository.

Claude Code 2.1.336 improved both in Claude Code on the web. In Outputs, a Show earlier files button looks for older files in long cloud and Remote Control sessions, so Noor presses it to search further back. Published artifacts appear above files, so anything published sits higher in Outputs.

For the recurring job, she edits the scheduled task's GitHub trigger. Its repository menu now lists the task's own repositories first. This replaced a second menu that could appear below it, so Noor makes her choice in the one menu and finds the task's repositories at the top.